Your offboarding job called the Claude API's unlink endpoint for a Linked billing user profile and got a `503`, so you can't tell which of the customer's connections ended. You want the remainder ended, with no deadline, and you want to keep any connection that the customer has made since. Take the `connection_id` values (`ocon_…`) that you had stored before the failed call and send an `auth.claude.com` revocation request for each one. That cleanup works at any time and ends only what's left. Linked billing is part of Claude Platform OAuth, a Beta Service.